**Q: An NDA came in with a residuals clause, and our playbook says nothing about those. How does the commercial-legal plugin handle a gap like that?**

It asks you and saves the answer. Under the nda-review skill in Anthropic's claude-for-legal repository, if the config has no `NDA triage positions` yet, or is silent on a term in the agreement under review, Claude asks for your default position: when the term should be GREEN, when YELLOW and when RED. Residuals clauses, survival period, and one-way NDAs where you are the receiver are the examples given. Claude then records the answer in `~/.claude/plugins/config/claude-for-legal/commercial-legal/CLAUDE.md` so the next review is consistent, and proceeds with the triage using the new position.